**Practice problems: name the Claude Code hook event**

In Claude Code, a hook runs automatically when a lifecycle event fires. For each situation, name the event.

**Problem 1.** A CI job starts Claude Code with `--maintenance` in `-p` mode and needs one-time preparation.
*Answer:* `Setup`. It also fires with `--init` in `-p` mode and with `--init-only`, and its purpose is one-time preparation in CI or scripts.

**Problem 2.** An API error cuts a turn short, and a script should record that.
*Answer:* `StopFailure`. The other two turn-ending events cover different cases: `Stop` is for Claude finishing its response, and `Interrupt` is for an interrupt ending the main conversation's turn.

**Problem 3.** A project relies on direnv, and the environment should follow along when Claude executes `cd`.
*Answer:* `CwdChanged`, which fires on a change of working directory and suits this kind of reactive environment management.

**Problem 4.** An SDK client sends the `register_repo_root` control request partway through a session.
*Answer:* `DirectoryAdded`. The event fires when a working directory is added mid-session, and `/add-dir` is the other way to trigger it.

**Problem 5.** What separates the answers to problems 3 and 4?
*Answer:* `CwdChanged` reports that the working directory became a different one. `DirectoryAdded` reports that another working directory joined the session.